**Knitting patterns where the chart is the pattern**

A craft app lets users upload knitting patterns as PDFs and ask questions about them. The developer planned a pipeline of several parts: one library to pull out the text, another to crop the images, and a third to rebuild the sizing tables. The stitch charts carry most of the meaning, so a text-only approach would lose it.

PDF support on Claude Platform makes the separate parts unnecessary. You send the PDF to Claude, and Claude can read the text, pictures, charts and tables in it.

For the craft app, that means sending the pattern file itself along with the user's question. The written steps, the photo of the finished sweater, the stitch chart and the table of sizes are all content types that PDF support covers. A pattern used repeatedly can be uploaded once through the Files API and referenced by `file_id`.